**What do people actually use server tools in batches for?**

I just learned that Claude API batch requests can include tools Anthropic runs, like web search, web fetch and code execution. I'm curious which jobs that suits, because I have a few big offline tasks piling up.

**Answer:** Three workloads are common. One is enriching a dataset with information from the web. Another is checking a large set of documents against current sources. The third is running analysis code over many files.

All server tools support batch processing, so none of these jobs has to be moved to synchronous requests just because it uses a server tool. The tool loop works as it does synchronously, with a higher per-turn iteration limit.